**Question:** I published to Anthropic's directory from my personal Max account without any permissions fuss. Now I'm an ordinary member of my company's Claude Enterprise organization. Does it work the same way there?

**Answer:** It differs by plan. On Pro, Max, and Ultra, you submit to the directory from your own account and there's no role to check, which matches your earlier experience. On Team and Enterprise, an Owner can submit. Enterprise adds a second route: an Owner can grant the **Directory** permission to other members through a custom role, set up under **Organization settings > Roles** (claude.ai/admin-settings/roles). As a regular member, ask an Owner either to make the submission or to give you a custom role with that permission.